**Worked example: one log file, two commands**

An agent built on Claude Managed Agents (beta, Claude API) is investigating a slow build. It uses a self-hosted sandbox, so a worker program on the team's own host executes its bash calls against a large build log.

First the agent counts the error lines in the log. The log file and the counting process stay on the worker. The number is the tool result, and it goes to the Managed Agents service, which Anthropic operates, because the model has no other way to see what the call produced.

Next the agent prints fifty lines of the log. The file still hasn't moved, but those fifty lines are now a tool result and reach the service, as the conversation history does. In a cloud environment, where Anthropic runs the sandbox, the history and results would travel the same way, and the sandbox's files and state would reach Anthropic as well.

The example marks the limit for anyone weighing a self-hosted sandbox for data that can't leave their network: files and processes stay, while tool output sent to the model leaves. The host is the team's to configure, log and audit under its own compliance and audit controls, but neither environment type alters the compliance coverage of Managed Agents or how long conversation history is kept.

Going further means self-hosted Claude Managed Agents, requested through an Anthropic account team. You then run the whole service and keep agents, sessions and session history on your infrastructure. By default, those fifty lines would still go to Anthropic with each model request, alongside the conversation history.